**sec-default and `registeredBy` at `tool.list` and `tool.offer`**

For tools that plugins register, Claude Code's built-in sec-default mod checks the entry's `registeredBy` field at `tool.list` and `tool.offer`. When it names a plugin in `prepend` or `append` (the organization's tiers), or a plugin whose id managed `enabledPlugins` turns on, the tool is listed as the organization's tiers listed it, whatever its name. A person's plugin can then neither remove nor reword it. Where a registered tool is listed by its name alone, sec-default reads whether it is the organization's off `mcp__<plugin>__<tool>`.